Priya builds a billing service and opened Claude Code after a week away. The model name in her session was one she had never seen, and she wanted to know what she was paying for before starting a long refactor.

The explanation is Claude Code 2.1.354, released December 21, 2026. It added two models and made them the defaults for their families on most plans and providers:

- Claude Opus 5.6, ID `claude-opus-5-6`, with 1M context, priced at $4/$20 per Mtok (million tokens)
- Claude Sonnet 5.6, ID `claude-sonnet-5-6`, with 1M context, priced at $2/$10 per Mtok

Priya can run `claude --version` to confirm that her install includes the release. One exception applied to a colleague of hers who works through Amazon Bedrock's Mantle endpoint (`bedrock-mantle`): at that release, neither Opus 5.6 nor Sonnet 5.6 was available there yet.